**Adding computer use next to browser use**

*I already pay about 6,600 tokens for the browser toolset. Since computer use also works with screenshots and clicks, I figured adding it to the same request would be covered. Correct?*

That figure covers less than you think. The roughly 6,600 input tokens apply to `browser_toolset_20260801` with its default members, paying for the browser member tool definitions and the tool use system prompt. Claude's computer use tool is a separate tool and brings separate token costs when you include it.

The same holds for the bash tool, the text editor tool, and any custom tools you define: each one carries its own costs alongside browser use. For the combined total of a Messages API request, estimate with the token counting endpoint or read `usage` in the response.